**Should we link our organizations before accepting the ZDR terms?**

*Ours aren't linked in Anthropic's Verification Portal. I thought I'd link them to save effort and unlink afterward if it's awkward.*

Unlinking isn't something you can do yourself, so make the decision before you link. A company offering zero data retention (ZDR) on Claude to its end customers from several unlinked organizations has two routes:

- **Stay separate:** an admin accepts the Platform Zero Data Retention terms in every one of the organizations.
- **Link them:** check first for reasons to wait, link the organizations at https://portal.anthropic.com/linked-accounts, and then accept the terms a single time.